**Sandbox binary paths in a local managed file while a higher source wins: honored or ignored by Claude Code?**

Honored. `sandbox.bwrapPath`, `sandbox.socatPath` and `sandbox.ripgrep` (the sandbox's `ripgrep` binary) are read from every admin source, so a lower-ranked MDM policy or managed settings file can set them under the default `"first-wins"` behavior, where most keys come only from the selected source.

Several other keys get this treatment as well: `allowAllClaudeAiMcps`, `sandbox.filesystem.disabled`, `sandbox.network.strictAllowlist` and `forceRemoteSettingsRefresh`. An opt-out from the commit trailer counts from any tier, whether it's written in `attribution` or in the deprecated `includeCoAuthoredBy`.

Admin sources are remote settings, MDM or OS-level policies, and managed settings files; the user-writable HKCU registry is excluded.